**`Anthropic\Client` with exactly one credential (PHP)**

`Anthropic\Client`, given one of `apiKey`, `authToken`, or `credentials`, authenticates with that value alone in the Anthropic PHP SDK release for Claude API version `2026-10-21`. It reads no credential from environment variables and none from a profile on disk.

```php
// ANTHROPIC_API_KEY is set in the environment
$client = new Client(authToken: $token); // only $token is sent
```

This differs from earlier versions of the SDK, where the key found in `ANTHROPIC_API_KEY` was sent along with the token.